**`summary_prompt`**

`summary_prompt` is an optional field of `compaction_control` that supplies a custom prompt for generating compaction summaries. It applies to `client.beta.messages.tool_runner` in the Anthropic Python SDK (0.74.1 or later). When the token threshold is exceeded, a summary prompt is injected as a user turn, the model writes a summary, and the history is cleared so that the task resumes with only that summary.

```python
compaction_control={
    "enabled": True,
    "summary_prompt": "Summarize completed tickets, their categories and the remaining steps.",
}
```

The field is described in the Claude Cookbook tutorial of November 24, 2025, which recommends server-side compaction for Opus 4.6.